Devon, a freelance web developer, wants to let an agent into a client's export folder for one working session. He does not want that access to land in his global settings.

The TypeScript Claude Agent SDK controls this with the `destination` field, which every `PermissionUpdate` (an operation that updates permissions) includes. Its type, `PermissionUpdateDestination`, takes five values:

| Value | Meaning |
| - | - |
| `"userSettings"` | Global user settings |
| `"projectSettings"` | Per-directory project settings |
| `"localSettings"` | Local project settings |
| `"session"` | Current session only |
| `"cliArg"` | CLI argument |

For a change limited to the current session, Devon chooses `"session"`:

```typescript
const oneOff: PermissionUpdate = {
  type: "addDirectories",
  directories: ["/clients/acme/export"],
  destination: "session",
};
```

Choosing `"userSettings"` would target his global user settings instead, and `"projectSettings"` would target the settings for that project directory.